`%5B%5D` is the percent-encoded form of the square brackets in `event_deltas[]`, the query parameter that requests Claude Managed Agents live previews (events streamed while the model is generating). It is useful on a command line, where a bare `[]` counts as a glob pattern. Encoding the brackets is one of two fixes, and quoting the URL is the other. The encoded request path looks like this:

```
/v1/sessions/{id}/events/stream?event_deltas%5B%5D=agent.message
```